List User Activity filtered by `project_id` was included in the project activity fix scheduled for November 24, 2026 in the Claude Enterprise Analytics API. With the filter applied, `message_count` and `distinct_conversation_count` can be higher, `last_activity_date` can be later, and more users can appear. An unfiltered call counts some of the same messages in `chat_cowork_unified_metrics.sessions.message_count`. As a result, one user's chat `message_count` can be greater with the filter than without it. The fix applied to data for November 20, 2026 (UTC) and later.